**Old configuration entries that no longer take effect**

Felipe restored a months-old `.claude.json` onto a new laptop. His permitted tools and environment values were listed in the file, yet Claude Code behaved as if they weren't there.

Claude Code 2.0.8 (October 4, 2025) removed four deprecated config options from `.claude.json`: `allowedTools`, `ignorePatterns`, `env` and `todoFeatureEnabled`. The release directed users to configure these in `settings.json` instead, so Felipe needs to set up his tool allowances and environment values there.

Version 2.0.8 carried two more changes that concern him as a Bedrock user working in an editor. It updated the Bedrock default Sonnet model to `global.anthropic.claude-sonnet-4-5-20250929-v1:0`, and it added drag-and-drop of files and folders in the IDE chat.